Long-running asynchronous work that nobody follows through frequent updates is the use Anthropic recommends for Claude Fable 5.2, since the model handles such tasks well. Interactive products can prompt for more communication, but within limits. Combining a harness progress reminder with prompt text for an opening line and final recap still leaves stretches in which Claude Fable 5.2 calls several tools before it next reports to the user.